SEP-2468 (Model Context Protocol proposal, created 2026-03-25) limits the reach of its backward-compatibility change. Flows that lack the `iss` issuer parameter are rejected where the authorization server has declared `authorization_response_iss_parameter_supported: true` in its metadata. Authorization servers that do not advertise this support are unaffected by that rejection. If such a server sends `iss` anyway, the MCP client still compares it with the expected issuer and rejects a mismatch.